**Timeline: when Zoom's official Zoom Apps samples were last updated**

The zoom-apps-sdk skill in the partner-built Zoom plugin for Claude (anthropics/knowledge-work-plugins repository) tracks Zoom's official sample repositories for Zoom Apps, which are web apps that run inside the Zoom client. For five samples it records a last update, a status and the version of the `@zoom/appssdk` package in use.

- **Oct 2023:** `zoomapps-texteditor-vuejs`, the Collaborate sample built with Vue and Y.js, was last updated. It uses SDK ^0.16.7 and is marked stale.
- **Nov 2023:** `zoomapps-customlayout-js`, the Layers API sample, received its last update. The skill marks it stale as well, and it uses SDK ^0.16.8.
- **Aug 2024:** `zoomapps-serverless-vuejs`, which shows a serverless app on Firebase with SDK ^0.16.21, was last updated. Its status is also stale.
- **Oct 2025:** `zoomapps-advancedsample-react`, the advanced React and Redis sample, was last updated. It uses SDK 0.16.0 and is marked active.
- **Dec 2025:** `zoomapps-sample-js`, a Hello World app in vanilla JS, was last updated. It is active and uses SDK ^0.16.26.

Status and SDK version do not move together in this list. The active React sample uses 0.16.0, a lower number than any of the three stale samples. For new projects the skill recommends `@zoom/appssdk` version `^0.16.26`, and only `zoomapps-sample-js` is listed with that version.

Two further official repositories, `zoomapps-cameramode-vuejs` and `zoomapps-workshop-sample`, are listed with no date, status or version. Outside Zoom's own repositories, the skill names one community library, `harvard-edtech/zaccl`, described as the Zoom App Complete Connection Library.